The initialise mode of the `/ip-legal:portfolio` skill, in Anthropic's claude-for-legal repository, ends by writing `portfolio.yaml` and showing a summary of asset counts, computed deadlines and items needing follow-up:

```
Portfolio register initialised.

Assets: [N]
  Trademarks: [N]   ([N registered] / [N pending])
  Patents:    [N]   ([N granted] / [N pending])
  Copyrights: [N]
  Designs:    [N]
  Domains:    [N]

Deadlines computed: [N]
Agent-managed / jurisdiction TBC: [N] — confirm with foreign associates
Unknown (missing key dates): [N] — fill in before relying on reports

Run /ip-legal:portfolio --report to see what's due.
```